**We hit the 10-tunnel limit in Claude Enterprise. Can I remove one for now and restore it next week?**

No. Removing an MCP tunnel archives it, and archiving is permanent. If someone later runs setup against the archived tunnel, it fails with a 400, and the only way forward is to set up a new tunnel.

At the limit of 10, you have two choices. You can remove a tunnel that you don't use, working with the person who runs its tunnel stack, or you can ask your Anthropic account team about the limit.

The same fix applies to the claude.ai message **This organization already has the maximum number of tunnels it may create**.